**Managing who belongs to an RBAC Group**

Putting a User into an RBAC Group with the Claude API takes a POST to `/v1/organizations/rbac_groups/{rbac_group_id}/members`, and a GET on that same path shows the current members. Taking a User out requires `DELETE /v1/organizations/rbac_groups/{rbac_group_id}/members/{user_id}`. Adding and removing are unavailable for `"scim"` groups, the ones an identity provider provisions, because the API cannot change their membership. These calls are named Add, List and Remove RBAC Group Member(s) in the beta Organization reference.